`user`, `agent`, `session` and `workflow_run` are domains that begin persisted event type strings in Claude Managed Agents (beta). Each string has the form `{domain}.{action}`, as in `user.message`, `agent.tool_use` or `session.usage`. Event deltas, which exist only on the stream, don't follow this convention. The `workflow_run.*` events, such as `workflow_run.created`, come in on the session's stream when the session's agent has dynamic workflows turned on.